Searching CloudTrail Management events for reads of usage or cost figures on Claude Platform on AWS is looking in the wrong category. Workspace calls under `/v1/organizations` are Management events, but the two analytics routes are recorded as Data events:

```text
GET /v1/organizations/analytics/usage   ListAccountUsage   Data
GET /v1/organizations/analytics/cost    ListAccountCost    Data
```

Each route has its own AWS IAM action, so a caller needs `ListAccountUsage` to read usage and `ListAccountCost` to read cost.